The data retention exemption, which lets a Claude Platform organization with Legacy zero data retention use supported Covered Models (the models that require data retention) under that arrangement, has a narrow scope. An organization qualifies only if it is for internal use and has HIPAA readiness turned off. One further limit depends on where the exemption came from: if it was granted through the application for Enterprise Frontier Safeguards, which is in beta, Cyber Verification Program requests fall outside it.